`reason_code: "indeterminate"` inside an `auto` evaluation of type `ask` means that the Claude Managed Agents server reached no determination about a tool call and paused it for your approval. `auto` is the permission policy that has the server evaluate each call. The relevant event fields are:

```json
{
  "evaluated_permission": "ask",
  "evaluation": {
    "type": "auto",
    "evaluated_permission": { "type": "ask", "reason_code": "indeterminate" }
  }
}
```

The session pauses exactly as under `always_ask`, and you respond with a `user.tool_confirmation` event.